`discovery_base` and `jwks_url` are optional fields of the `platform_federation_issuer_created` activity in the Claude API's compliance feed, `GET /v1/compliance/activities`. Both depend on `jwks_source`, the field describing how a new OIDC federation issuer's token-signing keys are obtained. `discovery_base` contains the base URL for the OIDC discovery document if a custom base was registered, and it is present only when `jwks_source` is "discovery". `jwks_url` contains the fixed URL at which the issuer publishes its token-signing keys, and it is present only when `jwks_source` is "explicit_url".